Grace manages operations at an architecture studio. Her sharing report lumps everyone together, and she would like separate columns for colleagues, teams, company-wide shares and outside collaborators.

The Claude Compliance API supplies that split. In the feed at `GET /v1/compliance/activities`, the `role_assignment_granted` and `role_assignment_revoked` activities, which record a role on a resource being given or taken away, carry `target_type`, the kind of grantee. Example values are "organization_member", "group", "organization", "account" for an account outside the organization, and "email" for an invitee identified by email address.

This Python snippet sorts one activity:

```python
columns = {
    "organization_member": "colleague",
    "group": "team",
    "organization": "company-wide",
    "account": "outside account",
    "email": "email invitee",
}
label = columns.get(activity.get("target_type"), "other")
```

The fallback matters because those values are examples and the field is optional and nullable.